**Troubleshooting: Claude's text editor tool in the Claude API**

*Claude asks to create or change a file, but nothing changes on disk.*

The text editor tool does not touch files by itself. Claude only requests file operations, and your application has to carry them out. Confirm that your code contains functions that handle Claude's requests, such as creating files, reading directories and replacing text. Without a function that acts on a request, the operation is not performed.

*You switched models and are unsure whether the stub is still right.*

The stub is the small object with a `type` and a `name` that you include in requests to use the tool. Its contents depend on which Claude model you are using, so a change of model is a reason to check it again. The Claude Academy course "Building with the Claude API" gives two pairings.

For models whose names start with "claude-3":

```json
{"type": "text_editor_20250124", "name": "str_replace_editor"}
```

For models whose names do not start with "claude-3":

```json
{"type": "text_editor_20250728", "name": "str_replace_based_edit_tool"}
```

Check both fields. The two stubs differ in their name as well as their dated type string: `str_replace_editor` goes with `text_editor_20250124`, and `str_replace_based_edit_tool` goes with `text_editor_20250728`.

*You need to confirm the version string for one particular model.*

A list of tool version strings covering all model versions is at https://platform.claude.com/docs/en/agents-and-tools/tool-use/text-editor-tool. Look up your model there and compare the entry with the stub that your application sends.